# How to open and use a channel's Configure page in Claude Tag

Claude Tag, which puts Claude in Slack, gives each channel a Configure page hosted on claude.ai. These steps show how a channel member reaches it and what to do there.

1. **Open the page.** Find any reply from Claude in the channel and click **Configure** in its footer. Alternatively, post this message in the channel, and Claude answers with a link to the same page:

   ```
   @Claude !configure
   ```

   Replies in DMs carry no Configure link, so start from a channel.

2. **Write the channel's instructions.** Edit the **Channel instructions** field. You need to be in the channel and also be a member of the Claude organization. If an admin has restricted editing to admins, ordinary members can't make the change.

3. **Decide when Claude speaks.** The **How Claude participates** setting determines whether Claude replies in this channel when nobody has @-mentioned it.

4. **Check what Claude can reach.** Go to the **Tools and access** tab, which displays the channel's resolved connections and any allowed domains. Members can read both lists but can't change them on this page.

5. **Add a plugin.** On the same tab, the **Plugins** card lists the plugins the channel has. Members may add more here, again unless an admin has restricted editing to admins.

6. **Review recurring work.** The **Scheduled tasks** tab lists the channel's routines and gives the schedule, status, and last run of each one. To change a routine, talk to Claude in the channel.